Claude Console settings can be used to turn on HIPAA readiness, but the Console interface is not a covered place to process protected health information (PHI). HIPAA readiness is Anthropic's arrangement for organizations that handle PHI with the Claude API under a signed Business Associate Agreement (BAA). Enabling the arrangement from the Console is supported. Usage through the Console interface, including any processing of PHI there, is on the list of things that the arrangement does not cover.